A per-case wall-clock ceiling is a hard limit on the total time one test case may take in a Claude app eval runner. It must be independent of stream liveness, since a hung streaming connection can emit keepalives indefinitely and defeat any inactivity-based timer. When the ceiling fires, the runner fails the case and records it as a timeout, not as a zero.